On Helm, a Claude Enterprise MCP tunnel uses the images that you built for a forward proxy once `values.yaml` gives each one a `repository` and a `digest`. Those values go inside the `gateway` and `tunnel` keys that are already in the file: `tunnel-gateway` under `gateway.image`, and `tunnel-client` under `tunnel.client.image`. A pull Secret must exist ahead of deployment and be listed in `imagePullSecrets`. Confirm the result by looking for your digests in the rendered chart's images.